**Compaction, tool-result clearing and the memory tool**

Compaction, tool-result clearing and the memory tool are three context-management primitives for long-running agents, each with first-party support in the Claude API. The Claude Cookbook notebook on context engineering, published March 20, 2026, compares them. Compaction compresses conversational history into a summary. Tool-result clearing drops tool output that the agent can fetch again. The memory tool persists knowledge across sessions in external storage. The three address different slices of the context problem, so the ones that matter for a given agent depend on where its context growth actually comes from.